Zeros in both `cache_creation_input_tokens` and `cache_read_input_tokens` do not always mean that a Claude Messages API request is misconfigured. A small demo that sets `cache_control={"type": "ephemeral"}` in the Python SDK and sends only a few sentences of history reports 0 for each value because it is too short to cache. The values can change after more turns accumulate. The condition at work is the minimum cacheable prompt length, which prompt caching requires a conversation to meet.